Claude Models on Google Cloud (Google managed) offers Enterprise Frontier Safeguards (EFS) for customer traffic in beta on the Messages API for Claude Fable 5.2, Claude Fable 5.1 and Claude Fable 5 only. EFS for customer traffic applies when a company serves Claude to its own customers. The separate platform Claude Models on Google Cloud (Anthropic managed) has a longer list that adds Opus, Sonnet and Haiku models to those three.